# Design note: safeguards for a test-and-deploy agent using Claude API async tools

**Context.** The agent runs on the Claude API with a model that supports async tools. Its test tool takes minutes, so the application answers each call with a running result (`"status": "running"`) and later sends the output as a late result, a `tool_result` block with the same `tool_use_id`. The agent also has a deploy tool that needs the user's approval.

**Late results are untrusted input.** Each late result repeats the job ID, which can help Claude match output to its call. The ID doesn't change what the content is: a late result remains tool output, and we handle it as untrusted.

**Delivery is not consent.** Late results travel in messages with the `user` role, and such a message may contain nothing but results. The approval logic must never treat that message as the user agreeing to a risky call. The deploy check is enforced in application code, since Claude can call the deploy tool while tests are still running.

**Repeat calls are harmless.** Rarely, Claude calls the same tool again and doesn't use the late result it received. Each test run costs us money, so a repeated call returns the job already underway, or the stored outcome if the job has finished. It never launches the work a second time.

**Waiting has a ceiling.** After Claude ends its turn with a call still running, the application chooses how long to wait for results. We set that limit above the duration of our slowest tool, and we end the outstanding calls when it expires.

**Final means closed.** Once the final result for a call has been sent, the application marks the call as ended. Output that trickles in afterward is dropped, because nothing may follow a final result.